# How to give a model what it needs to use MCP-served skills

A host application that connects a model to Model Context Protocol (MCP) servers can follow these steps, drawn from the non-normative host guidelines of SEP-2640, the MCP Skills Extension (created 2026-04-23, Final). A skill is a directory with a `SKILL.md` of instructions; `read_skill` and `read_resource` are the guidelines' example tools, each taking `server` and `uri`.

1. **List enabled skills in context.** Put MCP-served skills in the same list as filesystem skills, each with its `name`, `description` and identity, meaning your label for the server and the `SKILL.md` URI. The model passes the identity to load a skill.

2. **Mirror the list for users.** Show the merged list in your UI with an enable/disable control per skill and the server each one came from.

3. **Accept URIs that were never listed.** `skills/list` may return nothing or only part of a catalog. When `read_skill` names a pair your registry lacks, call `skills/get`; it yields the entry a listing would carry, or an error if the server does not serve the URI as a skill. Register, verify and approve the skill on the usual terms.

4. **State the server and base URI on load.** The `read_skill` result is one suitable place. The model can then resolve `references/GUIDE.md` to `skill://<skill-path>/references/GUIDE.md`, relative to the skill's root as on a filesystem. Verify each such read against the entry's `resources` array when it has one.

5. **Expose directory listings.** Instructions may name a folder such as `templates/`. If the originating server declares `directoryRead`, the host SHOULD make navigation available: route a `read_resource` call on a directory resource, such as `skill://pdf-processing/templates`, to `resources/directory/read` and return the children. Hosts that mount skills at virtual paths translate `ls` into the same method.